Before a kickoff meeting at a freight brokerage, a developer lists the access she needs for a tool that reads and edits Claude's settings in Slack channels. She wants to request the right key once.

Her tool will use the Claude Tag API, which is in beta and open to Claude Enterprise organizations only. It takes an Enterprise Admin API key that is bound at the organization level, meaning that it belongs to the organization as a whole. The primary owner can provide one, and it goes in the `x-api-key` header. Because the tool both reads and edits, she asks for two scopes: `read:claude_tag` for reads and `write:claude_tag` for changes.

Two `403` codes reveal a mistake here. `organization_level_scoped_api_key_required` means the wrong kind of key was sent, while `api_key_scope_missing` means the key lacks the scope that the endpoint requires.